The recipe-costing service at a bakery chain runs in a container that the developer attached to the same Docker network as the containers linking it to Claude. He'd like to roll out a settings edit during the morning bake without dropping requests.

His setup rules that out. An MCP tunnel in Claude Enterprise on a single Docker Compose host avoids a gap by starting a second Compose project before stopping the first. The second project gets its own network, so the method requires that your MCP servers (here, the costing service) don't use the first project's Docker network.

The bakery therefore deploys with a gap, from the install's deployment directory:

```bash
docker compose stop tunnel-client &&
  docker compose up -d --force-recreate mcp-proxy tunnel-client &&
  sleep 5 && docker compose logs mcp-proxy
```

Until open calls end and the new tunnel client connects, the host takes no new requests. A stopping client gives open calls up to 60 seconds.